An IT administrator at a logistics firm has three remote tool servers to hook up for Claude. One has a login page, one expects an API key on each request, and one uses an OAuth client. He wonders whether each needs a workaround.

Claude Tag has an authentication option for each of these custom MCP servers:

* **Sign in**: an admin signs in to the server once, and Claude acts as that account. This fits the server with the login page.
* **Fixed headers**: Claude sends an API key or token in a request header, and nobody signs in. This fits the API key server.
* **Plugin and credential**: a plugin declares the server, and a custom connector holds a credential of another type, such as **OAuth 2.0 client credentials**. This fits the third server.

All three servers must be reachable at a URL over the internet.